The "Finishing work" block is system prompt text that Anthropic suggests for Claude Fable 5.2 agents that end turns too soon. It tells the model to persist while it still owes requested work and to continue with anything that doesn't depend on the user's answer. Its first instruction reads:

```text
Please avoid stopping while you still owe work the user asked for. Be persistent and do not stop unless needed.
```

Errors, timeouts, locked files, empty results and failing tools are to be diagnosed and then worked through: wait and retry, fix the request, or use another tool or source. Adapt the text to your use case.